Who hears about new high-risk sessions or a paused agent in self-hosted Claude Managed Agents? Risk detection emails each of its alerts to one list of addresses that the operator configures on the server. The list has no default and is required for email. Entries are bare addresses such as `alerts@example.com`, and a form such as `Ops Team <alerts@example.com>` isn't allowed because it has a display name. The list is the `mail.recipients` setting, also known by the environment variable `CMA_MAIL__RECIPIENTS`.